Client logic that handles paused or denied tool calls in Claude Managed Agents can branch on why the server decided as it did, and audit records can store that reason. Under the `auto` permission policy, where the server evaluates each call, the value serving both purposes is `reason_code` in the event's `evaluation`. Codes such as `indeterminate` or `high_risk` are meant for your program and its records, and should not be displayed to end users as an explanation.